**Why delegated work in Claude Code still counts toward usage limits**

Usage in Claude Code can grow even while little text appears in your main conversation. One cause is delegated work: the assistant that receives the task makes requests of its own, and they draw on the same usage limits as the main conversation. That assistant is a subagent. What it keeps apart is its context window, where it works under a custom system prompt and specific tool access, while your permission rules continue to apply to it.